**The `requires_action` stop reason (Claude Managed Agents beta, Ruby SDK)**

`requires_action` is a stop reason found on a `:"session.status_idle"` event, read in Ruby as `event.stop_reason.type`. It signals that the session is waiting on the client and has not finished. A stream loop therefore stays open when it sees this value. The idle branch itself sends nothing, because each call gets its answer where that call's own event is handled.

```ruby
case event.type
in :"session.status_idle"
  break unless event.stop_reason.type == :requires_action # keep streaming
else
end
```